# Test plan: a trip-research agent on Claude Sonnet 5

The agent under test searches the web for train times and hotel options, reporting to the traveler as it works. Each test changes one thing.

**Test 1: default behavior.** Count tool calls on a fixed set of requests. Claude Sonnet 5 is more agentic by default than Claude Sonnet 4.6, quicker to call tools and to verify its own results, so an older baseline should not be assumed.

**Test 2: effort.** Repeat the set at `medium`, `high` and `xhigh`. The effort parameter is a lever for tool usage, and the `high` and `xhigh` settings show substantially more of it in agentic search and coding.

**Test 3: thinking off.** Run the set with `thinking: {type: "disabled"}`. Claude Sonnet 5 is then less likely to use tools or to think of searching. Since this agent depends on search, the system prompt needs an explicit nudge that says why and how to use the tool:

```text
Timetables and room availability change often. Use web search before quoting any time or price, and search each leg of the trip separately.
```

The same kind of instruction helps whenever search goes unused, whether thinking is on or off.

**Test 4: forced summaries.** Delete the inherited line "After every 3 tool calls, summarize progress" and read the traces. Claude Sonnet 5 provides regular, higher-quality updates by itself during long runs.

**Test 5: update format.** If those updates are too long or cover the wrong things, describe the desired form and give an example:

```text
Keep each progress update to one sentence naming the leg just checked.
Example: "Found three morning trains from Lyon to Turin; checking hotels next."
```